Fatima looks after the collection of approved answers at a consulting firm. After a rebrand, she has to find existing write-ups, correct the outdated ones and add a few that were never written. She wonders whether she can do all three from Claude.

The Loopio plugin for Claude connects Claude to Loopio, an RFP and proposal response platform, and lets users access and manage their content Library. Loopio's Claude Marketplace listing shows three tools for Library entries:

```
search_library_entries
create_library_entry
update_library_entry
```

The names match Fatima's three jobs: `search_library_entries` for finding entries, `update_library_entry` for changing one, and `create_library_entry` for adding a new one. Her firm needs an active Loopio subscription to use the plugin.